A finance graduate reading through the valuation instructions of the initiating-coverage skill can follow the steps but wants the reasoning behind the formulas. He wonders where the theory is kept.

In Anthropic's anthropics/financial-services repository, the skill splits the material across two files. The workflow document for Task 3 (Valuation Analysis), `task3-valuation.md`, focuses on execution steps. For a deep dive on methodologies, formulas and theory it links to `valuation-methodologies.md`.

That methodology file is the reference for five topics: discounted cash flow (DCF) theory and formulas, the details of calculating the weighted average cost of capital (WACC), terminal value methods, comparable companies theory and precedent transactions theory. So the student uses `task3-valuation.md` to learn what to do and in what order, and opens `valuation-methodologies.md` when he needs the background on one of those five subjects.